**The Artifact tool is off in one of our repos. Can I re-enable it from the top-ranked Claude Code policy?**

No. Once any eligible level sets `enableArtifact` to `false`, the Artifact tool is off, and no source turns it back on, including your highest-ranked policy. The `false` can come from any admin source (remote settings, an MDM or OS-level policy, or a managed settings file) or from the developer's user, project or local settings.

```json
{
  "enableArtifact": false
}
```

If the tool is missing in just one repository, that project's settings and local settings are the first places to look for this value. The rule requires Claude Code v2.1.242 or later.